"Build observability that agents can use" is the first project in Michael Moore's December 2026 Anthropic article "Seven security projects for defenders to start now." Its first step is to pick the 10 questions you would need answered in the first hour of an incident and time how long each takes today. Anthropic's previous post had recommended collecting logs centrally, keeping them well beyond 90 days and giving agents read-only access. The longer project is to make that data complete and accessible.